Azure Monitor tracks API usage, latency and error rates for Claude in Microsoft Foundry. Two other standard Azure services complete the monitoring picture. Azure Log Analytics lets you query and analyze request/response logs. Cost Management monitors the costs associated with Claude usage and forecasts them. Azure supplies all three through its standard patterns for monitoring and logging.